Marta administers developer machines at a publishing firm. Several teams have wired up their own scripts to run as hooks in Claude Code, and she had counted on the company's shell restrictions to contain them. She wants to know whether those scripts obey the same list of allowed folders and hosts.

They do not. Command hooks in Claude Code run outside the file, host, and credential limits of a Bash sandboxing policy. Bash sandboxing is the feature in which the operating system restricts where Claude's shell commands can write and which websites and servers they can reach. Requiring it through managed settings leaves command hooks untouched.

Hooks have their own control, the `allowManagedHooksOnly` key. Marta should look to that key when deciding how to govern hooks, because editing the sandbox policy's domain or path entries won't restrict them.